A junior analyst gets her draft back from a senior colleague with one comment in the margin: "Strong compared to what?" Her sentence had said that the company saw strong revenue growth.

The initiating-coverage skill, part of the equity-research plugin in Anthropic's anthropics/financial-services GitHub repository, addresses this habit. Its reference for Task 5 (Report Assembly), the step that writes the final research report, marks "lead with numbers" as a critical writing rule. A sentence should open with a quantified metric instead of a generic statement.

Its illustrative pairs show the difference. "The company saw strong revenue growth this quarter..." is incorrect, while "Revenue increased 150% YoY to $250M in Q4 2024, driven by..." is correct. "EBITDA margin expanded versus the prior year" becomes "EBITDA margin expanded 500bps to 30% vs. 25% in FY2023". YoY means year over year, and bps means basis points.